The one developer at a community theater is asked to build a little tool so the producer can turn budget notes into a spreadsheet and a donor slide deck. The producer already uses claude.ai, so there may be nothing to build. claude.ai supports Anthropic's pre-built Agent Skills, which are packaged instructions and resources for PowerPoint, Excel, Word and PDF tasks. These Skills are active when you create documents, and Claude uses them with no setup required. The producer simply asks for the spreadsheet or the deck.

claude.ai supports custom Skills too, the kind you author yourself. Should the theater later want its own donor-report routine followed each time, the developer could package that routine as a custom Skill and upload it as a zip file, on a Pro, Max, Ultra, Team or Enterprise plan with code execution enabled.